A study coordinator pictures a volunteer waking at 2 a.m. on a Saturday with a new rash. Whom does the volunteer call, and how soon must the clinic write it down?

Anthropic's clinical-trial-protocol skill answers both questions in the adverse event (AE) reporting text it drafts as protocol subsection 8.3.5. Participants are instructed to report all new symptoms, health problems or changes in health status immediately, and they carry a wallet card with a contact number that is available 24/7.

The site's duty comes in two parts. It documents every AE in the participant's medical record, which serves as source documentation, and it records the AE in the electronic Case Report Form (eCRF). The timeframe is within 24 hours of the site becoming aware of the event, so the coordinator's clock starts when the clinic learns of the rash. The skill's protocols are preliminary drafts and carry no FDA or IRB approval.